**Q: Before I try a review with Anthropic's prior authorization skill, what should I have ready to enter?**

Step 1 of the Intake & Assessment subskill in the anthropics/healthcare prior-auth skill collects four groups of information:

- Member information covers name, member ID, date of birth and state.
- The requested service needs a service type, a description, CPT/HCPCS codes and ICD-10 diagnosis codes. The service type is one of Procedure, Medication, Imaging, Device, Therapy or Facility.
- Provider information is the ordering provider's 10-digit NPI.
- Clinical documentation can arrive as pasted notes, an uploaded file or a summary.

Both code lists are entered as comma-separated lists, and the date of birth uses MM/DD/YYYY.